**The four timing conditions for a Claude API latency change**

Four timing conditions apply whenever a latency change on the Claude API is compared with the current setup:

1. Both setups run interleaved, alternating within the same run.
2. Both work on the same tasks.
3. The client doing the timing sees what production sees.
4. The prompt cache is warm.

An earlier number cannot stand in for the current setup, because latency varies with traffic load and time of day.